An infrastructure lead at a manufacturing company wants Claude apps gateway on ECS in private subnets, in a VPC that has no NAT gateway. Her first task dies with `ResourceInitializationError` before the gateway writes a single log line.

The task needs outbound access in order to start. When the subnets have no path to AWS Secrets Manager or Amazon ECR, it stops with that error. Egress through a NAT gateway solves it. Without one, she provides:

- an interface endpoint for Secrets Manager
- an interface endpoint for ECR
- an interface endpoint for CloudWatch Logs, which the `awslogs` log driver needs at the same startup stage
- an S3 gateway endpoint

The same error also appears when the execution role lacks `secretsmanager:GetSecretValue` on the three `gateway-` secrets' ARNs, so she should confirm that grant too.